A cleanup routine in a podcast show-notes generator loops over all helper agents and sends each a stop signal. Most requests pass quietly, but a few come back with a 400 error.

The difference lies in each thread's state. In Claude Managed Agents (beta) multiagent sessions, a thread is one agent's isolated event stream, and a `user.interrupt` carrying `session_thread_id` targets it. If the thread is already idle with the stop reason `end_turn` or `budget_reached`, the interrupt is a no-op and changes nothing. If the named thread has been terminated, the request is rejected with a 400.

The routine should skip terminated threads when it builds its list of targets. Threads resting on `end_turn` or `budget_reached` can be skipped too, since interrupting them has no effect.